**I run a shop on Bling and I'm not technical at all. I assume that connecting it to Claude through Bling MCP means writing scripts. Is that right?**

No. According to its listing in the Claude marketplace, Bling MCP works "without writing a single line of code." The plugin, which the listing describes as the official Model Context Protocol connector for Bling, links your Bling ERP account to Claude. Once the two are connected, the listing says you can query, manage and automate your retail and online operations in natural language. You put requests to Claude in ordinary sentences, and this applies to physical retail operations as well as online ones.